For equity valuation by the Discounted Cash Flow (DCF) method, the Model Builder plugin for Claude has a skill that draws its financial data from two kinds of material, SEC filings and analyst reports. The same skill constructs cash flow projections along with a weighted average cost of capital (WACC) calculation. In Model Builder's list of included skills it is named `dcf-model`.